The eval-audit-and-sweep skill's audit checklist, from Anthropic's "Picking the Right Model" workshop, includes a "Not too lenient" check for test-based or substring graders. It asks whether the grader is thorough enough to catch wrong answers. The checklist notes that when community efforts added more tests to popular code-generation benchmarks, several models' scores dropped by double digits because subtly broken solutions had been slipping through. The suggested test is to write a deliberately wrong-but-plausible answer and confirm that the grader fails it.